**Keeping a mod's value through resume, fork, rewind and compaction**

Four session events can matter to a value held by a Claude Code mod, the extension code in a plugin. The value can be made to return on resume, return on fork, follow a rewind and outlive compaction. The way to ask for this is to include `lasts: "transcript"` when calling `$.state.set`, an option available since version 2.1.333 of November 30, 2026.